Organization Admin is the role required to attach a customer-managed key (CMEK) in the Claude Console. A CMEK is held in your own key management service, and Anthropic uses it to encrypt your data. The attachment happens workspace by workspace: the admin attaches the key to every workspace that uses it. Claude Models on Google Cloud (Anthropic managed) is an exception on roles, because it calls for `roles/claude.admin` instead.